An advisor who wants to view the material behind a citation in a meeting prep doc gets one of two responses, and neither changes the doc. When instructions for displaying cited material exist for that system, Claude is to read all the files in the system's folder and follow them. Without a folder or relevant instructions, Claude states that it can't open the material from there and repeats the doc's citation and link. To find out which case applies, the pre-meeting skill in Anthropic's Claude for Financial Advisors plugin has Claude list `${CLAUDE_PLUGIN_ROOT}/providers/`.